**Q: Looking at the `code-quality` example, it seems each of the two agents is matched with one of the two skills. Am I reading that properly?**

Yes, they are paired one to one. In `code-quality`, the sample Claude Code plugin from the `plugin-structure` skill of `plugin-dev` (repository `anthropics/claude-plugins-official`), each agent file has an "Integration with Skills" heading. `agents/code-reviewer.md` says there that the agent "Automatically loads `code-standards` skill for project-specific guidelines." `agents/test-generator.md` says that its agent "Automatically loads `testing-patterns` skill for project-specific test conventions." Both skills ship inside the same plugin, in `skills/code-standards/` and `skills/testing-patterns/`.